Why did Anthropic move away from specialized agents and toward skills? The company set out its reasoning in a piece dated January 22, 2026. The approach it described gives an agent folders of instructions, scripts, and resources, organized around a SKILL.md file, which the agent finds and loads on demand for specialized work. Anthropic calls these folders Agent Skills, and the article that laid out the shift is titled "Building agents with Agent Skills: Equipping agents for specialized work."